**Reviewing a pull request for our Claude API proxy's outbound path. Give me the short checklist for preserved thinking.**

Check three things on the way out to Claude models with preserved thinking, such as Claude Mythos 5.2:

1. The `anthropic-beta` header goes through as the caller sent it.
2. `thinking.block_binding` goes through as sent as well. It pairs with the `thinking-binding-controls-2026-08-01` beta, and forwarding it without the header results in a 400 error.
3. Every `role: "system"` message stays at its position in `messages`. Relocating one into the top-level `system` field invalidates the thinking that the conversation already holds.

Flag any other rewriting too, since the proxy's edits change the caller's history and callers might be unable to see or fix them.